For a florist's ordering assistant, Claude reads a wholesaler's price page while calling two shop functions, one for stock and one for delivery slots. The delivery function times out, so the code returns only the stock answer. The Claude API rejects the request:

```text
`tool_use` ids were found without `tool_result` blocks immediately after: toolu_01PjgRJLbXrXEMZwDNYLnBqk. Each `tool_use` block must have a corresponding `tool_result` block in the next message.
```

This is the client tool error. In a turn that mixes a server tool such as `web_fetch` (run by Anthropic) with client tools (run by your code), three mistakes in the follow-up message trigger it, earlier than the error about an unresolved server call: content placed before the results, answers to only some of the `tool_use` IDs, and no `tool_result` blocks at all.

The florist's code needs one `tool_result` for every `tool_use` block, with nothing else in the message.